# Workspace, Prospector and web search compared in Common Room account research

One rule governs the account-research skill in the Common Room plugin: every fact in Claude's output must come from a tool call, and a section for which Common Room returned no data is omitted. Facts can arrive from three places, and the skill treats each differently.

| | Used when | What Claude is told to do |
|---|---|---|
| Common Room workspace | The company has a record | Include only the sections that have returned data |
| Prospector | The company isn't in the workspace, or a buying committee has gaps | Label the fields as Prospector |
| Web search | Data is sparse, or the user asks for news or external context | Search `"[company name]" news` for the last 30 days |

**Prospector** supplies descriptive fields. A company lookup queries `ProspectorCompany` on `groupWebsite` with `eq` and the domain, since `like` brings back unrelated companies, and asks for `description`, `employees`, `revenueRange`, `subIndustry`, `technologies` and `location`. Signals, scores and activity don't exist in Prospector, so Claude must not infer them, and Prospector fields stay separate from Common Room data. Prospector also supplies people. After Claude names the roles a deal needs but lacks (taken from company context or the user) and flags any champion who has left, it shows two or three Prospector contacts per gap from the account's domain, filtered by title and seniority, with their titles and why they fit.

**Web search** is skipped when Common Room's data is rich. Sparse means few properties, no activity and no scores. The search looks for funding, acquisitions, launches and executive changes.